How often Claude's Regulatory Legal plugin checks regulatory feeds on schedule depends on the cadence recorded in `~/.claude/plugins/config/claude-for-legal/regulatory-legal/CLAUDE.md`. The digest that gets posted is a filtered one, narrowed according to the user's materiality threshold. The component that follows this cadence, does the checking and posts the digest is a scheduled agent called `reg-change-monitor`.